**Q: What does the response from listing a connector's RBAC roles look like? I'm writing a parser.**

The List Connector RBAC Roles endpoint (beta Connectors API, Claude Enterprise only) returns `data`, an array of `BetaConnectorRBACRole` objects, next to a `next_page` token:

```json
{
  "data": [
    {
      "connector_id": "connector_id",
      "granted_via": "all_connectors",
      "permission": "allow",
      "rbac_role_id": "rbac_role_id",
      "type": "connector_rbac_role"
    }
  ],
  "next_page": "next_page"
}
```

Each object has five fields. `type` is always `connector_rbac_role`. `connector_id` is the connector's ID with the `mcpsrv_` prefix, and `rbac_role_id` is the role's ID with the `rbac_role_` prefix, as the RBAC Roles endpoints list it. `permission` gives the role's access level, and `granted_via` says where a grant exists; allow for it being null.